**Q: Aren't control limits basically the spec limits under another name? If I'm inside one, I'm inside the other.**

No, they are different things, and the root-cause-capa skill in Anthropic's Claude for Manufacturing plugin calls confusing them the most common error in this area. The mistake runs in both directions. A process can be inside specification and still out of control, and a process can be in control while producing scrap. Passing against one set of limits therefore does not settle the result against the other. For its SPC (statistical process control) drift check, the skill tells Claude to report against both the control limits and the specification limits, and to label which is which.